Entitlements can be read in two ways through the Zoom Marketplace API. When the goal is app user entitlements, the request is `GET /marketplace/monetization/entitlements`, whose operation ID is `getAppUserEntitlementRequests`. When the goal is one user's entitlements, the user's ID goes into the path, giving `GET /marketplace/users/{userId}/entitlements` (`getUserEntitlementRequests`). The Zoom plugin for Claude documents both in its reference file `marketplace-apps.md`.